**Command line or editor: how Stripe matched coding assistants to engineers**

Stripe's developer infrastructure team did not pick a single winning AI coding assistant. According to Anthropic's case study on Stripe, the team enabled six different assistants because different kinds of engineers gravitate toward different ways of interacting with a tool.

| Kind of engineer | Preferred experience |
|---|---|
| Infrastructure engineers | Command-line tools |
| Product engineers | In-editor experiences |

Scott MacVicar, who leads the team, tied this breadth to the pace of change: "Things are rapidly evolving here. We're really just going broad and haven't started doing any consolidation."

Claude Code, Anthropic's coding assistant, sits on the command-line side of the comparison. Its niche at Stripe was among developers looking for a capable assistant that fit the command-line workflows they already had, with no change of editor required.

Setup was kept off the engineers' plates. Through an internal distribution mechanism that Stripe built, Claude Code comes already installed on each engineer's laptop and development box, with rules, tokens and authentication configured in advance. MacVicar said it "just works out of the box so no one has to go make an account or read all the configurations."

The comparison stops short of ranking the tools. Stripe's engineers reported higher satisfaction with their tooling, and MacVicar summarized the mood as "Sentiment's up. People like it. The vibes are good." However, the team had not isolated metrics attributable to any single assistant, so the improved sentiment cannot be assigned to Claude Code or to any one of the other five.